**Worked example: bringing up a new release across two sandbox environments on Kubernetes**

An operator runs self-hosted Claude Managed Agents with one server Deployment named `cma-server`, no autoscaling, and two sandbox environments. The old servers are stopped, the backup is complete, and the database is much larger than a few gigabytes. The operator reaches the server through `kubectl port-forward`.

A new release migrates the database first and starts the server afterward. A long-running query or a long-running transaction can block that migration, so the operator begins by checking `pg_stat_activity` in the database and finds neither.

The server chart comes next, run from the top directory of the new archive. Because of the database's size, the operator adds `--timeout 30m`, which makes Helm wait for the migration:

```bash
helm upgrade cma-server kubernetes/server/chart --namespace cma-server -f cma-server-values.yaml --wait --timeout 30m
```

Only when that command has succeeded does the operator upgrade the sandbox chart. This step restarts the dispatcher, the component that manages sandboxes. It runs once per environment, each time with that environment's Helm release name, namespace and sandbox values file. The second environment here uses `cma-staging` as its release name and namespace:

```bash
helm upgrade cma kubernetes/chart --namespace cma -f cma-values.yaml --wait
helm upgrade cma-staging kubernetes/chart --namespace cma-staging -f cma-staging-values.yaml --wait
```

These sandbox commands suit this cluster because it is not the special case. A cluster on GKE 1.36.3-gke.1767000 or later with sandboxes on the `v1alpha1` API follows separate steps for its GKE version.

With both charts upgraded, the operator restarts the `kubectl port-forward` command to reach the server again.